A Java application built with Maven gains access to the Claude API once its build declares the right library. Three values go into the declaration: the group `com.anthropic`, the artifact `anthropic-java` and a version, which is 3.27.0 as shown here.

```xml
<dependency>
  <groupId>com.anthropic</groupId>
  <artifactId>anthropic-java</artifactId>
  <version>3.27.0</version>
</dependency>
```

This XML block is the Maven installation of the Anthropic SDK for Java, whose requirement is Java 8+.